**Q: Which Anthropic headers does the Bedrock call for archiving a Managed Agents session take, and are they mandatory?**

Two headers are defined for the Amazon Bedrock Archive Session endpoint (`POST /anthropic/v1/sessions/{session_id}/archive`), and both are marked optional. The first, `anthropic-version`, is a string. The second, `anthropic-beta`, is an array of AnthropicBeta values. The reference curl example for this beta endpoint includes both, with these values:

```bash
-H 'anthropic-version: 2026-10-21' \
-H 'anthropic-beta: managed-agents-2026-04-01'
```

So the example pairs version `2026-10-21` with the beta value `managed-agents-2026-04-01`. These two are separate from AWS authentication: the same example also signs the request with AWS Signature Version 4 and sends an `x-amz-security-token` header.